A bike shop owner wants one email to past customers, saved in Mailchimp, and assumes his subscriber list there can supply the recipients. The outreach-composer skill in Anthropic's small-business plugin has rules for both parts.

According to the skill, Mailchimp's campaign planner refuses single campaigns and only produces multi-channel plans, meaning email plus SMS plus social. Claude is therefore told to write a one-off email within the skill, in the owner's voice, and save it to Mailchimp as content. It should not route a single message through the planner, and it should not report a refusal as a failure.

For recipients, the skill tells Claude to treat the Mailchimp audience list as unavailable unless a call actually returns it. The recipient list is built from the CRM, the owner's customer record system, or from the owner's own file.